`mcp_servers` in the body of a `/v1/messages` request means that the call uses the MCP connector, a beta Claude feature that connects to remote Model Context Protocol (MCP) servers with no separate MCP client. That parameter also settles how the data is handled. Such requests are not eligible for zero data retention (ZDR), and they are not eligible for HIPAA coverage either. Anthropic retains the data according to its standard policy, and this includes the tool definitions and execution results exchanged with the MCP servers.